**If I want to restyle the chat page in the Chat SDK × Claude Managed Agents quickstart, everything I need is in `web/` and it's React, correct?**

Correct on both the location and the framework. The `web/` directory of `managed-agents/chat-sdk` in anthropics/claude-quickstarts holds the chat page, built with React and `useChat`, and it includes the sidebar and the activity feed. The sidebar shows your conversations, each a Claude Managed Agents session, and the activity feed shows the research analyst's tool calls as they happen. esbuild bundles the page. While `npm run dev` is running, edits to `web/` apply when you reload the browser.